Post-webinar feedback in Zoom comes from `GET /metrics/webinars/{webinarId}/participants/satisfaction`, operation `participantWebinarFeedback`. Beside it under `participants` sit `/qos` and `/{participantId}/qos` for quality of service (QoS) data and `/sharing` for sharing/recording details. Higher up, `/metrics/webinars` lists webinars, `/metrics/webinars/{webinarId}` gives details and `/metrics/webinars/{webinarId}/participants` returns participants. This layout parallels the one used for meetings, and both belong to the Dashboards tag of the Zoom Accounts API as inventoried by the Zoom plugin for Claude.